**How to Profile a Codebase the Way claude-automation-recommender Does**

The claude-automation-recommender skill, from the claude-code-setup plugin in anthropics/claude-plugins-official, recommends Claude Code hooks, subagents, skills, plugins and MCP servers (external tool integrations) after studying a project with Read, Glob, Grep and Bash. Its first step, Phase 1: Codebase Analysis, gathers context with these commands:

```bash
# Detect project type and tools
ls -la package.json pyproject.toml Cargo.toml go.mod pom.xml 2>/dev/null
cat package.json 2>/dev/null | head -50

# Check dependencies for MCP server recommendations
cat package.json 2>/dev/null | grep -E '"(react|vue|angular|next|express|fastapi|django|prisma|supabase|convex|stripe)"'

# Check for existing Claude Code config
ls -la .claude/ CLAUDE.md 2>/dev/null

# Analyze project structure
ls -la src/ app/ lib/ tests/ components/ pages/ api/ 2>/dev/null
```

After running them, sort the findings into nine indicator categories.

1. Note the language and framework from package.json, pyproject.toml and import patterns; these inform hooks and MCP servers.
2. Look for React, Vue, Angular or Next.js, which point toward Playwright MCP and frontend skills.
3. Check for Express, FastAPI or Django, which inform API documentation tools.
4. Identify Prisma, Supabase, Convex or raw SQL, which inform database and backend MCP servers.
5. Record external APIs such as Stripe, OpenAI or AWS SDKs, which suggest context7 MCP for docs.
6. Find Jest, pytest or Playwright configs, which inform testing hooks and subagents.
7. Spot CI/CD through GitHub Actions or CircleCI, which points to the GitHub MCP server.
8. Search for Linear or Jira references, which point to an issue tracker MCP.
9. Examine docs patterns such as OpenAPI, JSDoc and docstrings, which inform documentation skills.